Turning the Compliance API off is not always accepted. If an organization has a feature that requires the Compliance API, a request to `POST /v1/organizations/compliance_settings` (Update Compliance Settings, a beta Claude API endpoint) that sets `state` to `disabled` can be refused. A developer can find the responsible feature named in the error message. The refusal arrives as a 400 error, and the value of `error.details.error_code` is `compliance_api_in_use`.